**Q: What commands can I paste to confirm my Zoom RTMS backend is up and tracking sessions?**

The RTMS 5-Minute Preflight Runbook in the Zoom plugin (anthropics/knowledge-work-plugins) gives two copy/paste validation commands:

```bash
curl -sS "$RTMS_BASE_URL/api/health"
curl -sS "$RTMS_BASE_URL/api/pipeline/status"
```

The first calls `GET /api/health`, which should show that the service is alive. The second calls `GET /api/pipeline/status`, which should show the active session count you expect. Both commands build their URL from the `RTMS_BASE_URL` shell variable. The runbook's expected result is healthy service JSON from the health check and correct visibility of the active pipeline from the status check. These probes belong to the preflight pass that the runbook recommends before deep debugging.